**Writing `1e6` or `64_000` for a timeout, token budget or retry count**

Large numbers can be written with an exponent, as in `1e6`, or with an underscore between groups of digits, as in `64_000`. Both spellings, scientific notation and digit separators, became valid in version 2.1.211 of Claude Code, Anthropic's agentic coding tool for the terminal. They apply wherever Claude Code reads an integer environment variable, the kind used for timeouts, token budgets and retry counts.